**My agent's work all happens on websites. Does Claude Opus 4.8 have something meant for that, or is general computer control the only tool?**

Claude Opus 4.8 supports the browser use tool, which is intended for tasks inside webpages. Its identifier is:

```text
browser_toolset_20260801
```

Browser use is offered alongside computer use, which Claude Opus 4.8 supports through the `computer_toolset_20260801` toolset and the `computer_20251124` tool version. For an agent whose job stays within webpages, the browser use tool is the one designed for that scope. Take care when typing the name, since the browser toolset and the computer toolset share the same `20260801` date suffix and differ only in the prefix, `browser` versus `computer`.